Kenji freelances for small software firms, and a client wants an assistant that opens code reviews and bills customers. He is designing his own Model Context Protocol (MCP) server alongside existing ones and wants his multi-step tools to refer back to something created earlier in a familiar way.

SEP-2567 (Final, created 2026-03-11) recommends explicit state handles, in which a create tool returns an ID that operating tools then accept. It lists the official remote GitHub and Stripe MCP servers as existing examples for durable resources.

On GitHub's server, `create_pull_request` returns a PR number, which `pull_request_read`, `update_pull_request` and `merge_pull_request` take. On Stripe's server, `create_customer` returns a customer id, which `create_invoice` and `list_subscriptions` take.

Kenji can follow the same create-then-operate structure. His creation tool returns the identifier in its result, and each later tool names it as an ordinary parameter, with no protocol extension involved.